**Looking up a database record after each async Claude reply**

A callback that takes Claude's response and then queries a database blocks the thread it runs on. For this kind of work, the latest version of the Anthropic Java SDK lets you supply the executor yourself. Create a dedicated one: an `ExecutorService` handed to the client is shut down when the client closes, which rules out sharing it with other clients or the rest of your application. The builder method that receives it is `completionExecutor`, shown here with virtual threads (Java 21 or later):

```java
AnthropicOkHttpClientAsync.builder()
    .fromEnv()
    .completionExecutor(Executors.newVirtualThreadPerTaskExecutor())
    .build();
```